**I need JSON with fixed fields from Claude, not a paragraph that mentions the values somewhere. What in tool use helps?**

Use a tool schema, since it enforces the shape of the output. In the Claude API, you define a tool by describing the inputs it takes, and a call to that tool arrives as a `tool_use` block holding the tool name and a JSON object of arguments. Put the fields you want into the schema, and your application reads them from those arguments. Structured output with a guaranteed shape is one of the standard reasons to choose tool use over prose that merely happens to contain the information.